Agent Skills, Anthropic's reusable capabilities for Claude built from files and folders, supply Claude with details about how a user wants certain work done. Anthropic names three kinds of work: creating documents, analyzing data and automating workflows. The stated result, in Anthropic's words, is that "you get consistent outputs every time," because the skill carries the user's preferred way of doing the task.